**Sixty invocations: automating a skill's trigger test**

Testing an Agent Skill's `description` with 20 queries, each run 3 times, means invoking the agent 60 times, which calls for automation. Where the agent client allows it, a run can end as soon as the outcome is clear (the skill was consulted, or work started without it), which can reduce time and cost significantly. The automation iterates through the queries file, repeats each query `RUNS` times and tallies triggers. For each query, this trigger eval script emits a record built by the `jq` expression below.

```bash
jq -n \
  --arg query "$query" \
  --argjson should_trigger "$should_trigger" \
  --argjson triggers "$triggers" \
  --argjson runs "$RUNS" \
  '{query: $query, should_trigger: $should_trigger, triggers: $triggers, runs: $runs, trigger_rate: ($triggers / $runs)}'
```